**How applying-brand-guidelines is laid out**

The `applying-brand-guidelines` example skill in Anthropic's claude-cookbooks repository divides its `SKILL.md` into eight parts. Brand Identity comes first, then Visual Standards, which covers the color palette, typography and logo usage. Document Standards gives rules per file format. Content Guidelines handles tone of voice, standard phrases and data presentation. The remaining parts are Quality Standards, Application Instructions, Scripts and Notes.